# Specification: Response Requirements for an Inference Hooks Endpoint

**Scope.** These requirements cover the reply that an AI security server returns to Anthropic under Inference hooks (Claude Enterprise only). A *verdict* is the JSON answer that allows or denies a request. A *webhook failure* is an exchange that yields no valid verdict, and the organization's failure handling setting then decides the outcome.

**Status and action**

- **R1.** Both outcomes use HTTP 200. The required `action` field tells them apart.
- **R2.** `action` is `"allow"` or `"deny"`. Any other value, an unparseable body or a non-200 status counts as a webhook failure, never as a deny.

**Transport**

- **R3.** The body is uncompressed, and Anthropic reads no more than 64 KiB of it.
- **R4.** The server relies on neither redirects, which aren't followed, nor cookies, which are ignored.
- **R5.** Additional JSON fields are permitted, because unknown fields are ignored.

**Optional fields**

- **R6.** `deny_reason` is a string or null, written for the end user. It has a 500-character limit, has no effect on `allow`, and might not reach the user on a file frame (a request about an uploaded file).
- **R7.** `reference_id` is a string or null holding the server's own evaluation ID, up to 50 characters from `[A-Za-z0-9._:/-]`. It is recorded on the `inference_hooks_request_denied` compliance activity and never displayed to the end user. It carries no request content and no personal data.

**Consequences of a violation**

Breaking the format of an optional field doesn't cancel a deny. A long `deny_reason` is truncated, and a malformed `reference_id` is dropped silently.

**Conforming example**

```json
{
  "action": "deny",
  "deny_reason": "This request matches a rule set by your administrator.",
  "reference_id": "scan_01HXPT4R9V"
}
```